**Payments, AI media, and diagrams: what the directory accepts**

An MCP connector that draws charts, diagrams, or UI mockups as a design tool is allowed in Anthropic's connector directory. One that uses AI models to generate video, audio, or images is not accepted. Neither is a connector that moves money, sends cryptocurrency, or transfers any other financial asset. Financial transfers and AI media generation are the two categories that Anthropic's review criteria name as unsupported use cases.